A `handoff_request` is what the Launch Radar orchestrator emits when a launch needs a full legal review memo rather than a radar entry. The request targets the `launch-review` skill, which runs in a fresh session, so the orchestrator does not draft the memo inline. Routing is handled by `scripts/orchestrate.py`. Launch Radar is the Claude Managed Agent template in anthropics/claude-for-legal that scans launch trackers and triages upcoming launches for product counsel.